Approval just came through, yet attaching your bucket to the workspace is still refused? New approvals for customer-owned storage under Enterprise Frontier Safeguards (EFS, beta) may need a short time to reach the Admin API, so resend the External Storage attach request, escalating to your Anthropic account team if refusals persist. Where the workspace has no approval yet, that team arranges it, but first confirm an Organization Admin accepted the EFS and Enterprise Data Controls terms. The code in both situations is `grant_required`, on a 400 error.